Messages API support for service tiers comes with a precondition for the tier that is prioritized over all others. Before the Claude API can assign a request to Priority Tier, the organization must already hold a Priority Tier commitment. Anthropic no longer sells these commitments, and service tiers as a whole are legacy. Existing holders may continue through their contract end date. An organization without one that needs guaranteed capacity is directed to contact sales at https://claude.com/contact-sales.